# How to supply credentials to a Claude Managed Agents session

In Claude Managed Agents, credentials are collected at session setup, once the agent config and the environment (the sandbox config) are settled. They bind when `sessions.create()` is called. A vault is the store that holds MCP and API-key credentials.

1. **List what needs authentication.** Go through the MCP servers that the agent declares, the API keys that the job uses, and the repositories that are mounted.
2. **Get a vault.** Use an existing one, or make one with `vaults.create()`.
3. **Add one credential per MCP server.** Call `vaults.credentials.create()` for each declared server. An agent with both GitHub and Linear MCP servers needs two calls. The platform pairs each MCP credential with its server by URL, so the URLs have to match, and it refreshes these credentials automatically.
4. **Store API keys as `environment_variable` credentials.** The real key is substituted at egress, meaning when the request leaves the sandbox. Code running inside the sandbox sees a placeholder.
5. **Give each repository mount its token.** Every `github_repository` mount takes an `authorization_token`. A GitHub MCP server still needs its own credential from step 3.
6. **Run a smoke test.** A test session exercises the credentials.

Vault credentials are write-only: they can be stored but not read back. Two consequences follow for debugging. Inspecting the vault will not reveal a stored value, and printing an `environment_variable` credential from `bash` in the sandbox shows the placeholder, which is the expected result and not a sign that setup failed.